Upgrading the Anthropic PHP SDK to 1.0 broke a used-car listing writer on one developer's laptop: Claude API calls now stop with an error. Her environment still has `ANTHROPIC_PROFILE=dealer-old`, the name of a saved login that no longer exists on the machine.

`ANTHROPIC_PROFILE` selects a profile, a login stored by `ant auth login` that the SDKs also pick up. In current Anthropic SDKs, pointing it at a profile that doesn't exist is an error, with no fall-through to other credentials. Two older lines behave differently: the PHP SDK before 1.0 and the TypeScript SDK before 1.0 skip the missing profile, which is why the leftover name went unnoticed.

She can look up a real name with the `ant` CLI and set the variable to it, or create the missing profile by logging in:

```sh
ant profile list
ant auth login --profile dealer-old
```